**Q: Could someone explain Claude Opus 4.6, 4.7 and 4.8 to a beginner? Does the biggest number have the biggest context?**

Context doesn't separate them: all three have a 1M context window on the Claude API. Capability does. Claude Opus 4.8 is the most capable model in the Opus 4 series, with clearer, warmer writing, and its 1M context comes at standard pricing with no long-context premium.

Moving from Claude Opus 4.7 to 4.8 means swapping the model ID to `claude-opus-4-8` and re-tuning your prompts, with no new breaking changes.

Claude Opus 4.6 is an older model. It supports adaptive thinking, which is the recommended mode, and 128K max output tokens, but large outputs require streaming.